**Ids and `ref` values used as paths**

A path taken from run data, such as a case id or a `ref`, is itself data on a custom eval or hillclimb page built with the `claude-api` skill. The generating script reads, inlines or links it only if it is a regular file that resolves inside the flow directory, the folder holding that flow's run files. For an inputs review page, the boundary is the directory the inputs came from. Symlinks, `..`, absolute paths and URLs are all rejected.